**Voyage AI models on AWS Marketplace: listing and instructions**

Voyage AI models, the embedding models that Claude Platform's embeddings guide describes, have a presence on AWS Marketplace in addition to the Atlas Embedding and Reranking API. The listings appear under MongoDB's seller profile, at https://aws.amazon.com/marketplace/seller-profile?id=c9032c7b-70dd-459f-834f-c1e23cf3d092. Deployment instructions are kept in the MongoDB documentation, on the page "Deploy Voyage AI models using AWS Marketplace".